**Q: First time with totalVI here, and my protein measurements look really noisy. Is there a cleaner version of them I can pull out of the model?**

There is. The scvi-tools troubleshooting guide in Anthropic's Bio-Research plugin (anthropics/knowledge-work-plugins) recommends using denoised protein values, which are the second output of `model.get_normalized_expression(return_mean=True)`. It also advises checking your isotype controls, found by looking for "isotype" among the names in `adata.uns["protein_names"]`. Those controls should have low mean expression in `adata.obsm['protein_expression']`, and the loop below prints each mean.

```python
_, protein_denoised = model.get_normalized_expression(return_mean=True)

for i, name in enumerate(adata.uns["protein_names"]):
    if 'isotype' in name.lower():
        print(f"{name}: mean={adata.obsm['protein_expression'][:, i].mean():.1f}")
```